A finance associate has just created a transaction in TRES Finance, dated some months back, and wants a link that takes his manager straight to that one row right away.

The tres-ledger-link skill in the TRES Finance plugin for Claude Code is mainly for general, ad-hoc filtered views, but its rules describe this narrower case too. To pin a single just-created transaction so that a pending or backdated row shows immediately, the link sets `transactionHash` together with `dateType=All%20time`:

```
https://<subdomain>.tres.finance/ledger?transactionHash=<hash>&dateType=All%20time
```

The `transactionHash` parameter holds the transaction's hash, and `All%20time` is the URL-encoded form of the date type `All time`. No `fromDate` or `toDate` goes into this link, because the skill says they are ignored under `All%20time` and should not be included.